The Zoom plugin is a partner-built Claude plugin in the anthropics/knowledge-work-plugins GitHub repository, kept under `partner-built/zoom-plugin`, for planning, building and debugging Zoom integrations. Its video-sdk skill contains a file titled "Zoom Video SDK Linux - API Reference", at `skills/video-sdk/linux/references/linux-reference.md`. That file lists the classes of the Zoom Video SDK for Linux in tables, grouped by category, such as Core SDK, Raw Data Interfaces, Helpers and Handlers. It attributes its content to https://marketplacefront.zoom.us/sdk/custom/linux/.